**Q: I assumed I could pull the native Zoom Meeting SDK from a public package manager, the way I installed the web one from npm. That works, doesn't it?**

No, the Web npm packages are the exception. According to the "Known Limitations & Quirks" reference in the Zoom plugin, a partner-built plugin in Anthropic's knowledge-work-plugins repository, the Zoom Meeting SDK and Video SDK are not available on public package managers for native platforms.

Apart from the Web npm packages, both SDKs must be downloaded from the Zoom Marketplace at marketplace.zoom.us, and you have to sign in first. For a native build, plan on signing in to the Marketplace and downloading the SDK there.